Priya runs IT for a logistics firm whose team is renaming its git organization. She plans to edit the repository address in the company's Claude Desktop configuration and deploy it on Friday, expecting nobody to notice.

In Claude Desktop on 3P, that edit alone removes people's plugins. A plugin marketplace is a catalog file, `marketplace.json`, that lists Claude plugins, and each marketplace has an entry in `allowedPluginMarketplaces`. Changing an entry's `repo`, `url`, or `path` makes Claude Desktop treat it as a new marketplace and uninstall the old marketplace's plugins.

When the new location holds the same marketplace, Priya can keep the plugins by following the move procedure. She updates every device to Claude Desktop 3.6556.1 or later and keeps the marketplace and plugin names unchanged. In one configuration change, she replaces the old entry with a new one whose `expectedName` matches the marketplace `name`, and she leaves `expectedName` set afterward.